**`anthropic.Anthropic()` and the federation variables**

`anthropic.Anthropic()`, called with no arguments in the Python SDK, can authenticate through Workload Identity Federation (WIF) when the environment supplies the settings. The SDK automatically reads five variables: `ANTHROPIC_IDENTITY_TOKEN_FILE`, `ANTHROPIC_FEDERATION_RULE_ID`, `ANTHROPIC_ORGANIZATION_ID`, `ANTHROPIC_SERVICE_ACCOUNT_ID` and `ANTHROPIC_WORKSPACE_ID`. An Amazon EKS Pod spec is one place to set them.

```python
import anthropic

client = anthropic.Anthropic()
message = client.messages.create(
    model="claude-opus-5-6",
    max_tokens=1024,
    messages=[{"role": "user", "content": "Hello from EKS"}],
)
```